Platform support for Claude structured outputs, which constrains Claude's output to a JSON schema, is stable in each of these places:

- Claude API
- Claude Platform on AWS
- Amazon Bedrock
- Amazon Bedrock (bedrock-runtime)
- Microsoft Foundry
- Claude Models on Google Cloud (Anthropic managed)
- Claude Models on Google Cloud (Google managed)